**Questions and answers about the AI Governance Plugin**

*What is it?*
It is `ai-governance-legal`, a plugin in Anthropic's claude-for-legal repository on GitHub. In-house AI governance counsel use it to triage use cases, run AI impact assessments, review vendor AI terms, and analyze gaps between regulation and policy.

*How does it know a team's positions?*
The plugin is built around a team practice profile. The profile is learned from the team's AI policy, a reference impact assessment and key vendor AI agreements.

*What happens on the first run?*
The user runs `/ai-governance-legal:cold-start-interview`. The interview covers four topics: whether the user is a builder, a deployer or both; which regulations actually apply; what the use case red lines are; and what good impact assessment looks like there. Afterward the plugin reads the seed documents, meaning the team's own materials, to pick up its real positions and house style.

*Can it draft an AI usage policy?*
Yes, as a first draft. The `/ai-governance-legal:policy-starter` command writes a firm AI usage policy sourced from published model policies (ABA, state bars, ILTA, CLOC, NIST, EU AI Act, peer policies) and adapts it to the practice profile. An attorney must review the result, which is not a finished policy.

*Does the plugin reach legal conclusions?*
No. Its README states that every output is a draft for attorney review that is cited, flagged and gated. The plugin's part is to read the documents, apply the playbook, find the issues and draft the memo. Reviewing, verifying and deciding belong to a lawyer.